**Four behaviors to confirm in a sample Zoom chatbot**

A help message, the reply "Pong! 🏓", a set of buttons and a confirmation message are the four results a developer looks for when checking the sample Zoom Team Chat bot. The first three come from slash commands typed in chat: `/mybot help`, `/mybot ping` and `/mybot demo`, in that order. The fourth follows from clicking a button. Together they make up the testing checklist in the chatbot setup example of the Zoom plugin, a partner-built plugin in Anthropic's knowledge-work-plugins repository.